**Making an API key persist for Claude Code in bash or zsh**

An API key that should outlast one terminal session on macOS or Linux goes into the shell config file. Bash users append it to `~/.bash_profile` and apply the change:

```bash
echo 'export ANTHROPIC_API_KEY="your-api-key-here"' >> ~/.bash_profile
source ~/.bash_profile
```

Users of zsh, which macOS runs by default, edit `~/.zshrc` instead:

```bash
echo 'export ANTHROPIC_API_KEY="your-api-key-here"' >> ~/.zshrc
source ~/.zshrc
```

Forgetting about such a line is a common mistake, because Claude Code bills the key's API account ahead of any subscription. The line permanently defines `ANTHROPIC_API_KEY`.